**Q: Is there any way to control which sites my Claude Managed Agents agent looks at?**

Yes. Anthropic announced in the Claude changelog on August 19, 2026 that developers can choose which websites a Claude Managed Agents agent can read. You do it by setting allowed domains or blocked domains on the agent's two web tools, web search and web fetch. The parameter names are `allowed_domains` and `blocked_domains`, and the tools are identified as `web_search` and `web_fetch`. The changelog entry is titled "Choose which websites a Claude Managed Agents agent can read" and lists the account type as API, so the change applies to API accounts.